**AI CRM by MakeBox: An Introduction**

AI CRM by MakeBox is a plugin listed in the Claude marketplace. Its listing gives the purpose in one line: "Work with an authorized CRM location through MakeBox MCP." CRM stands for customer relationship management, and MCP stands for Model Context Protocol. The word "authorized" recurs in several of the component descriptions, which tie their work to an authorized CRM location.

The plugin includes a connector named Makebox Crm, which connects to mcp.makebox.ai. Alongside the connector come several named components, and three of them show how the plugin moves from connection to orientation to everyday work.

The first, `ai-crm-setup`, deals with getting connected. It guides a user along one of two paths: connecting an existing compatible CRM location to MakeBox MCP, or finding a MakeBox CRM plan. That plan is sold separately.

The second, `ai-crm-overview`, is for working with the authorized AI CRM by MakeBox location. The listing gives it three jobs:

- identify the current account
- find CRM tools
- follow the user's permissions

The third, `ai-crm-operator`, assists with the records and activities inside an authorized MakeBox CRM location. Its scope covers contacts, conversations, scheduling, opportunities and supported workflows. The qualifier on workflows is part of the description: the assistance is for those that are supported.

A user who wants to link a compatible location has a task for `ai-crm-setup`, one who wants to know which account is current has a task for `ai-crm-overview`, and one who wants help with a contact has a task for `ai-crm-operator`.